`Anthropic\Middleware` is the interface for class-based middleware in the Anthropic PHP SDK. An implementing class defines `handle()`, which takes a `RequestInterface` and a `\Closure` named `$next` and returns a `ResponseInterface`. The request and response types live in `Psr\Http\Message`. An instance is registered under the `middleware` key of the client's `requestOptions`.

```php
use Anthropic\Middleware;
use Psr\Http\Message\RequestInterface;
use Psr\Http\Message\ResponseInterface;

final class TracingMiddleware implements Middleware
{
    public function handle(RequestInterface $request, \Closure $next): ResponseInterface
    {
        return $next($request->withHeader('x-trace-id', bin2hex(random_bytes(8))));
    }
}

$client = new Client(requestOptions: ['middleware' => [new TracingMiddleware()]]);
```